A marketing manager who owns her company's Claude Team plan has just seen Fin, Anthropic's AI support bot, hand her question to the human team. She sits watching the chat panel, expecting an agent to start typing within seconds, and assumes something broke when nobody does.

Nothing broke. Anthropic's support for Claude is asynchronous, meaning that the answer comes later instead of in a real-time exchange. Once a request reaches the team, a specialist investigates it and replies in the same conversation. How long that takes varies by plan and by the severity of the issue, so two customers who write at the same moment may wait different lengths of time. She can return to her work and read the specialist's reply in the support messenger or in her account email.